Developers deciding whether a workload belongs on Claude Opus 5.5 or Claude Sonnet 5.5, and looking to spend less on each completed task, have an Anthropic session aimed at both problems. It pairs an account of the two models from Anthropic's research team with practical guidance from its Applied AI team. The session is available on demand under the title "Building with the Claude 5.5 Family: Choosing the Right Model and Getting More from Every Token."